**Could someone sketch the catch block for garbled tool JSON in the streaming tool runner? Mine either swallows API errors or loops forever.**

For the Claude TypeScript SDK's beta tool runner, rethrow API errors, limit consecutive failures, and otherwise rebuild the runner:

```typescript
// runner was declared with let, using stream: true
for (let attempt = 0; ; attempt++) {
  try {
    for await (const messageStream of runner) {
      const message = await messageStream.finalMessage();
      attempt = 0; // only consecutive failures count
      // check message.stop_reason here
    }
    break;
  } catch (err) {
    if (err instanceof Anthropic.APIError || attempt >= 2) throw err;
    runner = client.beta.messages.toolRunner({ ...runner.params });
  }
}
```

A consumed runner can't be iterated again. `runner.params` holds the conversation so far without the failed turn, so finished tool calls aren't repeated. If your `stop_reason` check throws, rethrow that error too. Answering with an `is_error` tool result isn't available: the `tool_use` block never completed, leaving no `tool_use_id` to reply to.